A creative professional who wants to decide deliberately how AI figures in their practice, basing the choice on analysis while keeping hold of what makes the work theirs, has a dedicated option on Claude Academy. The course that builds this kind of AI fluency for makers is titled "AI Fluency for creative work".